**I assumed the org rate-limit listing in the Claude API would give me one row per model. Instead some rows cover several models and others don't look like models at all. What is each row?**

Rows are organized by rate-limit group, not by individual model. In the response of `GET /v1/organizations/rate_limits`, a beta organization endpoint, every entry stands for exactly one group. A group can be a model family, which explains the rows covering several models. It can also be an API-surface category, such as the Message Batches API or the web search tool, which explains the rows that aren't models. Whichever kind it is, the entry carries the set of limiter values that apply to that group.